# Troubleshooting: new conversations ignore the default model or effort in Claude Enterprise

**New conversations open on a member's last model.** This is the standard behavior, because the model picker is sticky by default. Turn on "Always start with the default model and effort level" in Organization settings > Models. After that, every new conversation begins on the organization's default model and default effort level, although members remain free to change both inside a conversation. The switch is supported in chat, Claude Cowork, Claude Code, Claude for Microsoft 365, Claude Design and Claude Science. A role that sets its own default model has the same switch in the role editor.

**Claude Code starts on a different model.** Check two things. The organization default applies to Claude Code on CLI 2.1.199 or later. A model pinned for Claude Code through managed settings takes precedence over the organization default for the CLI and IDE.

**One product uses a model nobody selected.** The organization default covers new conversations in chat, Claude Cowork, the unified Claude experience, Claude Code and Claude for Microsoft 365. Where the selected model isn't available in a product, Anthropic's recommended default is used.

**The starting model changed after a launch.** Sticky defaults upgrade on their own. When a launch changes the default model, the sticky model moves to the new default.

**A role's default effort won't go as high as wanted.** Effort level is how much thinking Claude applies to each response. A role's default model can have a default effort level, either Anthropic's recommended default or a specific level, but it can't exceed the effort cap, the maximum selectable level, for that model.